`get_organisation_info` is a Xero tool that returns an organisation's country and currency, along with the base currency that its profit and loss (P&L) report is in. The tax-season-organizer skill in Anthropic's small-business plugin tells Claude to read it first in quarterly mode whenever the business context has no Country or Currency. The skill's guide says to confirm the Xero quarterly tool names, this one included, before the first live run.